An agent for a code-migration service spends several turns learning from the customer which folders must stay untouched. It then hands a batch of files to a helper agent, and the helper edits those folders anyway, as if it had never heard the conversation.

It hadn't. In a Claude Managed Agents (beta) multiagent session, every agent runs in its own thread, a context-isolated event stream. Threads share the container's filesystem, but they do not share conversation history or tools. What the coordinator (the delegating agent) learned from the customer stays in the coordinator's thread.

There are two ways to get the instruction across. The coordinator can state the off-limits folders in the message it delegates with, or it can write them to disk, where the subagent can read them. The subagent's tools come from its own agent config, so the developer should also check that it has what the edit needs.